Nine tool entries are allowed for the automated pull request review command in anthropics/claude-cookbooks. Three are `gh` Bash patterns: `Bash(gh pr diff:*)`, `Bash(gh pr view:*)` and `Bash(gh pr review:*)`. Two are `git` Bash patterns: `Bash(git diff:*)` and `Bash(git log:*)`. Task, Read, Glob and Grep complete the list. All nine appear under the `allowed-tools` key in the frontmatter of `.claude/commands/review-pr-ci.md`, the file that defines the `review-pr-ci` command.